**The Feature tab settings for the Hello World Zoom App**

The Feature tab of an app in the Zoom Marketplace, under Zoom App, receives three values in the Zoom plugin's Hello World Zoom App quick start. The Home URL is the https URL of the ngrok tunnel. The Redirect URL is the same URL with `/auth` added. The Domain Allow List takes only the bare ngrok hostname, with no `https://` prefix. With the placeholder host `abc123.ngrok.io`, the entries read:

- Home URL: `https://abc123.ngrok.io`
- Redirect URL: `https://abc123.ngrok.io/auth`
- Domain Allow List: `abc123.ngrok.io`